Ravi's team built an MCP App for their project-planning product, including an embedded website that shows a live board. The connector is now published in the Claude directory with the Community label. Its tools work, but the embedded website and the app's entry points are unavailable.

The listing's label explains this. For a connector in the Claude directory, an MCP App's embedded websites and entry points are available only under a Verified listing, not under a Community listing. The connector's tools are unaffected, because tools run the same way under either label.

Community is the default result of submitting a server. Anthropic may escalate listings flagged as highly useful to Claude users to Verified review, and that escalation is assessed automatically. Ravi should plan for his connector to be useful through its tools alone while it remains a Community listing.